**Updating a Python loop that reads `row.actor` and `row.amount`**

Claude Enterprise code that prints monthly per-user cost from the legacy `user_cost_report` reads the actor and amount directly on each row. In the beta Usage and Cost Analytics API, dimensions nest under `group` and metrics under `cost`, and the actor needs a `None` check plus a `type == "user_actor"` check. Grouping by `product` as well shows where each person's spend went. The method providing these rows is `client.beta.organization.analytics.cost.list`.

```python
import anthropic

client = anthropic.Anthropic()

rows = client.beta.organization.analytics.cost.list(
    starting_at="2026-09-01T00:00:00Z",
    ending_at="2026-10-01T00:00:00Z",
    actor_types=["user_actor"],
    group_by=["actor", "product"],
    limit=100,
)

for row in rows:
    actor = row.group.actor  # was row.actor
    if actor is not None and actor.type == "user_actor":
        print(actor.user_id, row.group.product, row.cost.amount)  # was row.amount
```